Choosing the direct method for a cash flow statement does not remove the indirect calculation, because a supplemental indirect reconciliation is still required. The direct method is allowed yet seldom used, while most statements take the indirect route of beginning at net income and adjusting for non-cash items. This guidance, given under the heading of ASC 230 / IAS 7, comes from the GAAP presentation notes of the `financial-statements` skill, part of the finance plugin in Anthropic's knowledge-work-plugins GitHub repository.